A student learning medical coding is stuck on a practice note. It describes a blood pressure follow-up, mentions an old fracture in passing, lists a "possible" infection, and records a symptom that a confirmed diagnosis already accounts for. He is unsure how much of this should be billed.

The ICD-10-CM Coding Skill, part of the Claude for Healthcare plugin, settles such cases through claim selection, its step for deciding which conditions belong on the claim. It puts on the reason for visit and the conditions managed during the visit. It leaves off history mentions, uncertain diagnoses and symptoms already explained by a coded diagnosis.

Applied to his note, the condition followed up and managed at the visit goes on the claim. The old fracture stays off as a history mention, the "possible" infection as an uncertain diagnosis, and the symptom because a coded diagnosis explains it.